Tool definitions sent to the Claude API may carry `input_examples`, an optional field that holds concrete, valid inputs for the tool. Its job is to show Claude how to use the tool more effectively. The field is especially worthwhile for complex tools: those whose inputs contain nested objects, those with optional parameters, and those whose inputs are sensitive to format. Clear descriptions still matter most, so the examples add to a detailed `description` and don't replace it. User-defined tools and some Anthropic-schema client tools accept the field.